**Q: A former colleague asked for a higher spend limit last month, and now I can't find that request through the Claude API. I assumed the list endpoint returns every request ever made. Is something broken?**

Nothing is broken, but the assumption is wrong. The List Spend Limit Increase Requests endpoint, `GET /v1/organizations/spend_limit_increase_requests`, leaves out any request whose requester is no longer a member. Once your colleague stopped being a member, the request dropped out of the results. Omitting the `status[]` filter returns approved, denied and pending requests alike, but the exclusion of former members still applies. Don't treat this list as a complete history of all requests: counts built from it cover only requesters who are still members.